**Can an MCP server hide a task from the list but still allow lookup by ID?**

*My plan: keep `tasks/list` tidy by leaving some tasks out, while clients can still fetch them with `tasks/get` if they know the ID. Allowed?*

Not under SEP-1686, the Model Context Protocol Tasks proposal created 2025-10-20. If a requestor (the party that sends the request) can retrieve a task through `tasks/get`, that task MUST also be retrievable through `tasks/list` for that same requestor. The rule is stated per requestor: whatever a given requestor can fetch by ID has to be reachable in its listing too. To keep responses small, use cursor-based pagination instead of omitting tasks. SEP-1686 is the historical record of the experimental feature in the `2025-11-25` specification, so later protocol changes are not reflected in it.